Each month Fatima, who leads FP&A at an insurance brokerage, retypes the same background into Claude Cowork: the size at which a variance counts as material, which slide template to use, and the wording the CFO likes. One month she forgot the cutoff.

A Claude Cowork project removes that repetition. Fatima creates a project from her board-prep folder, and the materiality threshold, the slide template and the CFO's preferred phrasing stay attached to it.

Recurring values belong in the project instructions. Once the materiality figure is stored there, a prompt asking for "top movers above our materiality threshold" refers to her team's own number every month, and she no longer has to restate it.